**I was going to attach the user profile ID as an HTTP header on my Claude requests to Bedrock. Is that the right place?**

A header is the wrong spot on this platform. Amazon Bedrock's `bedrock-runtime` endpoint does support Claude's user profiles feature, but the user profile ID has to travel in the request body. Support also depends on the model: the feature works on the Claude models that accept a user profile ID, so verify that the one you call is among them. With such a model, move the ID out of your headers and into the body of the request.